Backstage at a touring theatre company, an app has agents for lighting cues, props and crew calls. Its developer has sketched a loop that visits each agent in turn to ask whether it is waiting for something, plus a router that sends answers back to the right one.

Neither piece is needed with Claude Managed Agents (beta). Each agent works in its own session thread, but events that need your client are cross-posted to the primary thread at `/v1/sessions/{session_id}/events/stream`. That covers tool permission requests and custom tool calls awaiting a result. Each one carries `session_thread_id`, which tells you the thread it came from.

Reply with `user.tool_confirmation` (including `tool_use_id`) for a permission request, or `user.custom_tool_result` (including `custom_tool_use_id`) for a custom tool. The server routes the reply to the correct thread automatically, so a single listener on the primary thread serves all three agents.